**Why a coordinator keeps using an older sub-agent version**

A newer sub-agent version does not reach a Claude Managed Agents coordinator until the coordinator itself is updated, because its roster is captured as a snapshot at create or update. An entry written without a version resolves to whichever was latest at create time, and adding `version` pins it. The other two entry types spawn copies of the coordinator or name an advisor model.

```
{type:"agent",id}
{type:"agent",id,version}
{type:"self"}
{type:"advisor", model:"<model id>"}
```

These entries fill the `agents` list in `multiagent:{type:"coordinator", agents:[…]}`, declared on the coordinator agent.